**Q: A colleague told me that Accenture and Deloitte are both Global Premier partners for Claude. Is that right, and who else is in that group?**

Your colleague is correct. On the Claude marketplace's Service partners page, the directory of certified experts who help organizations roll out Claude, both Accenture and Deloitte carry the Global Premier label. The Global Premier partners shown there also include Bain & Company, Boston Consulting Group, Capgemini and Cognizant. Global Premier is one of three tiers that the directory uses; the other two are Preferred and Select.